The **eligibility list** is a file tied to onboarding customers for Enterprise Frontier Safeguards (EFS). Companies on Claude Platform on AWS or Claude Models on Google Cloud (Anthropic managed) have two ways to obtain it. One is an API download made from a Claude Platform organization, which must both be approved to offer EFS and have accepted the EFS terms. The other is to have the Anthropic account team send the file.